A procurement lead at a logistics company is shortlisting outside firms to watch the company's laptops, accounts and cloud systems, and wants to know who eSentire is and where AI fits in. Anthropic's customer case study on eSentire describes it as a medium-sized cybersecurity company based in North America. It is a managed detection and response (MDR) provider, meaning it finds and contains attacks on its customers' behalf, and it protects millions of endpoints across thousands of customers worldwide. The AI sits in eSentire's Atlas platform, which uses Claude to run autonomous threat investigations. Atlas analyzes four kinds of telemetry, the signal data that systems produce: endpoint, identity, network, and cloud. The stated aim of combining them is to catch and contain attacks in minutes.